**The `tags` body parameter**

`tags` is the body parameter of Update Project Tags in Claude's Admin API (beta, for eligible Claude Enterprise organizations). It is a map of changes to merge into the project's tags and can hold at most 64 tag keys. A string of 1 to 256 characters sets or replaces that tag key's value, and `null` removes it. Tag keys absent from the map keep their values, and an empty map, `{}`, changes nothing.

```json
{
  "tags": {
    "foo": "x"
  }
}
```